**Which Anthropic API fits an internal access-review tool?** *Every quarter I click around to see who has which role, which workspaces exist and what API keys are out there. I only know the API for sending prompts.*

Use the Admin API, which manages the organization itself. Its scope includes members and their roles, invites, workspaces and workspace members, and API keys, so it covers your whole review. It also handles service accounts, workload identity federation (WIF), customer-managed encryption keys (CMEK), rate limit reports, and usage and cost reports.

Two things fall outside it. The Admin API does not send messages to Claude, and user profiles for your end customers live in a separate User Profiles API.